**I assumed turning on live previews for a Managed Agents session would show tool calls and subagent output as they're generated. I only see the main agent's text. What did I miss?**

Nothing is misconfigured; the feature is narrower than you assumed. Live previews in Claude Managed Agents, enabled per stream connection with the `event_deltas[]` query parameter, cover assistant text on the one thread that the connection is reading. Tool use, tool results and MCP results are never previewed. Activity on any other thread is never previewed on that connection either, so the session-level stream previews just the primary thread. To watch a subagent's text as it is generated, open that subagent's own stream at `GET /v1/sessions/{sid}/threads/{tid}/stream` and opt in to previews there.